**Self-test: true or false on Message Batches in the Anthropic C# SDK**

In these statements, `client` is an `AnthropicClient`, `batch` is a message batch (a group of requests sent together to the Message Batches API), and `item` is one result from that batch.

**1. Batch results are read with a method called `Results`.**
False. That method does not exist. Results come from `client.Messages.Batches.ResultsStreaming(batch.ID)`.

**2. A typical batch program imports three SDK namespaces.**
True. They are `Anthropic`, `Anthropic.Models.Messages` and `Anthropic.Models.Messages.Batches`. Alongside them go `System`, `System.Linq` and `System.Threading.Tasks`.

**3. A result is either a success or an error, with no other case.**
False. `item.Result` offers four methods: `TryPickSucceeded`, `TryPickErrored`, `TryPickCanceled` and `TryPickExpired`.

**4. The doubled `Error` in the code below is a typing slip.**

```csharp
if (item.Result.TryPickErrored(out var failed))
{
    Console.WriteLine(failed.Error.Error.Type.Raw());
}
```

False. When `TryPickErrored` returns true for a failed request, `failed.Error.Error.Type.Raw()` is the right path to the error type, with `.Error.Error` written twice.

**5. A successful result exposes the whole message, and the text is picked out of its content blocks.**
True. After `TryPickSucceeded(out var ok)` returns true, the message is in `ok.Message`, and this code prints the text of each `TextBlock`:

```csharp
if (item.Result.TryPickSucceeded(out var ok))
{
    foreach (var text in ok.Message.Content.Select(b => b.Value).OfType<TextBlock>())
    {
        Console.WriteLine(text.Text);
    }
}
```

**6. The batch methods are called directly on the client object.**
False. They are reached through `client.Messages.Batches`, as in `client.Messages.Batches.Retrieve(batch.ID)`, after `AnthropicClient client = new();` has created the client.